A developer on a city permitting team does her software work with Claude in several local folders. She is switching laptops, has already exported her Claude data to a zip file, and wonders whether she needs to do anything about those folders.

She does. For people who use Code, the part of Claude Desktop meant for software work, moving to a new computer under Claude for Government has an extra step. She copies the folders she works in to the same place on the new computer. Next, she opens each folder in Code and selects Trust workspace. After that, she imports the zip file: Settings, Import and export, Import, then Choose file.

The move works only if her organization allows it, and both laptops need an up-to-date Claude Desktop and the same operating system.